**Why doesn't `response.content[0]` give me the answer? I want a Python script that logs both the reasoning and the reply.**

With thinking on in the Claude Messages API, the first block isn't always the answer, so loop over `response.content` and branch on `block.type`. A `"thinking"` block carries its summary in `block.thinking`, and a `"text"` block carries the answer in `block.text`. Include `"display": "summarized"`; without it, Claude Opus 5.6 returns thinking blocks with no text.

```python
client = anthropic.Anthropic()

prompt = "Is 15% off plus a $10 coupon better than 25% off on $80?"

response = client.messages.create(
    model="claude-opus-5-6",
    max_tokens=16000,
    thinking={"type": "adaptive", "display": "summarized"},
    messages=[{"role": "user", "content": prompt}],
)

for block in response.content:
    match block.type:
        case "thinking":
            print(f"Thinking: {block.thinking}\n")
        case "text":
            print(f"Answer: {block.text}")
```

Thinking counts toward `max_tokens`, so the limit has to cover both the reasoning and the reply.